A university library's research assistant runs on Claude, and its developer needs the autumn term's spend, September through December, in one report. She also wants a minute-by-minute view of exam week.

The Usage and Cost Analytics API (beta) supplies both, though not in one call. A request to `/v1/organizations/analytics/usage` or `/v1/organizations/analytics/cost` spans 31 days at most, so the term takes one request per month. With `time_bucket_width=1m`, which splits rows into one-minute UTC buckets, the ceiling is 24 hours, so a seven-day exam week takes seven requests. In Python:

```python
import anthropic

client = anthropic.Anthropic()
edges = ["2026-09-01", "2026-10-01", "2026-11-01", "2026-12-01", "2027-01-01"]

for start, end in zip(edges, edges[1:]):
    for row in client.beta.organization.analytics.cost.list(
        starting_at=f"{start}T00:00:00Z",
        ending_at=f"{end}T00:00:00Z",
    ):
        print(start, row.cost.amount)
```

These two ceilings aren't the whole story for requests grouped by claude.ai project or project tag. Such requests have their own limits on the range, the time bucket, and `ending_at`.